# Decision guide: an implementer meets a hard case

In a migration run with the Claude Code Migration Kit, an implementer is an agent that translates code into the target language under the rules in `templates/RULEBOOK.md`. The template gives a fixed answer for each of the following situations.

**The target language lacks the construct, and the §2 mapping table lists it.** Use the listed translation. Each such construct has exactly one canonical mapping, and inventing a second one violates a rule. Constructs missing from the table are handled at review: a reviewer who sees an unlisted construct flags it for the table.

**Neither the table nor the inventory decides the case.** The inventory is the per-site record of decisions that implementers look up. When both are silent, the UNKNOWN rule applies. Pick the most conservative representation that the target offers, mark it `TODO(port):` with the open question, and continue. In the template's words, "UNKNOWN is an answer; a stalled batch is not."

**The original code misbehaves.** Malformed output or a crash in the original is reproduced bug-for-bug under the BUG rule, and the site is marked `BUG(port):` with a repro. Step 6, behavior matching, asserts the defective output. A fix ships only in a flagged post-parity change, because fidelity is the port's job and improvement is a separate, reviewable commit.

**The translation cannot be expressed safely.** §3 sanctions exactly one escape hatch, and it must be used visibly. Every use carries a justification comment:

```
// SAFETY: <why this is sound>
```

The template's example allows `unsafe` where the original code was already unsafe and never as a way to silence the borrow checker on safe logic.